An escape-room company added saved puzzle notes to its hint-writing agent. Its TypeScript code picks up jobs in one service and hands them to another for execution, and now each job fails with `the work item carried no sessions token` in the log.

In Claude Managed Agents (beta), each work item that a self-hosted worker claims carries a per-session `secret` (`Secret` in C# and Go). Memory stores need that value to reach the worker. When it doesn't, the work item fails with this line, which Go surfaces as the `ErrSessionMemoryNoToken` error. The first fix to try is forwarding the work item's `secret` across the handoff.

A second cause produces the identical message: memory stores on self-hosted sandboxes are not enabled for the organization. If a worker that polls and runs sessions in one process still logs the line, contact support.